A user who types "should we look at this" or "triage this teaser" is using wording that Anthropic's private-equity plugin ties to a particular skill. The same holds for "screen this deal", "review this CIM" (a CIM being a confidential information memorandum) and "deal screening". These requests arise when someone is going through new deal flow, sorting inbound materials, or weighing whether a first call is worth taking. The skill they trigger is deal-screening, in the anthropics/financial-services repository on GitHub.